Two kinds of "too much searching" appear in the logs of a salary benchmarking tool for recruiters, and its developer has been handling both by raising one setting.

The web search tool in the Claude Messages API has two separate error codes for this, each returned as `error_code` in a `web_search_tool_result` block within a 200 response. `too_many_requests` means the rate limit was exceeded. `max_uses_exceeded` means Claude went past the maximum number of web search uses, the cap that the developer sets on the tool:

```json
{"type": "web_search_20250305", "name": "web_search", "max_uses": 5}
```

Raising `max_uses` addresses only the second code. The cap covers a single turn, and failed searches count against it. `max_uses_exceeded` applies when Claude calls web search directly; when the excess calls come from code execution, the code execution run ends with an error instead.